**My MCP server needed extra input from the client before it could return a prompt. Where do the client's answers go?**

They go in the params of a `prompts/get` request. In Model Context Protocol (MCP) version 2026-07-28, `GetPromptRequestParams` inherits three fields from `InputResponseRequestParams`: `_meta`, `inputResponses` and `requestState`.

The `inputResponses` field is a map of the client's responses to server-initiated input requests. Its keys correspond to the keys in the server's `InputRequests` map, and each value is the client's result for that request. The `requestState` field is a string. Both of these are optional, while `_meta` is required. As an example, an `inputResponses` value answering an input request keyed `github_login` looks like this:

```json
{
  "github_login": {
    "action": "accept",
    "content": {
      "name": "octocat"
    }
  }
}
```